**On-call runbook: what your client sees when Claude Managed Agents runs under `auto`**

This runbook is for engineers who operate a client application for Claude Managed Agents. A permission policy controls whether a tool's calls run automatically, wait for approval, or are evaluated by the server. With `{"type": "auto"}`, each call ends in exactly one of three ways.

**The call ran and nobody was asked.** The server determined that it was safe. For built-in tools and MCP tools, a safe call executes as it would under `always_allow` and never comes to your client for approval. Because it runs before any person sees it, `auto` is not a human checkpoint, and the effects may not be reversible. Custom tools differ: your application executes them, so a safe call does arrive, marked `allow`.

**The call was denied.** The server evaluated it as high-risk, and the tool did not run.

**The call is waiting.** The server reached no determination, so the session paused exactly as it does under `always_ask`. Your client must answer:

```json
{ "type": "user.tool_confirmation", "tool_use_id": "sevt_abc123", "result": "allow" }
```

- `tool_use_id` is the `sevt_...` event ID of the paused call.
- `result` is `"allow"` or `"deny"`, and a deny may add `deny_message`.
- Check `evaluated_permission` on the event before sending. The confirmation is valid only when that value is `"ask"`; any other event produces a 400.

If approvals appear stuck, find out whether the agent uses async tools. In that case only the call that asks for confirmation waits, and `session.status_idle` might not be emitted, so a client that reacts to that event alone can miss the request.